**Exporting more than one file from an MCP App**

Two exports can reach the user together or one after the other, but an MCP App in Claude should not send them as overlapping requests. A second request from the same view (a rendered instance of the app's UI) that arrives while the **Download file** dialog is still open leaves one of the pair with `isError: true`. The safe options are to put all the files into one `contents` array, or to await each result before starting again. A `waiting` flag that ignores clicks during a pending `app.downloadFile` call enforces the sequence.